The Zoom plugin's Android Video SDK skill, in Anthropic's knowledge-work-plugins repository, covers session management and media handling alongside custom UI work. For session management, it addresses joining, leaving and participant state, all managed through Video SDK events. For media and data, it addresses the camera, microphone, share, chat and command paths. Raw data paths are also within its scope, and the skill marks those as optional.